Knowing which tool was called and with what input is what application code gets to work with when it handles tool calls from a Claude Managed Agents (beta) SSE stream in Rust. The input arrives as a JSON value, so the project needs one more dependency:

```sh
cargo add serde_json
```

With that crate in place, the developer writes two functions taking a name and a `serde_json::Value`. They are `approve`, which should deny when nobody is watching and never allow every paused call, and `run_custom_tool`:

```rust
fn approve(name: &str, input: &serde_json::Value) -> bool { todo!() }
fn run_custom_tool(name: &str, input: &serde_json::Value) -> String { todo!() }
```